A fifth-grade math teacher is preparing three versions of a fractions lesson. She worries that the students who need the most help will glance at their worksheet and conclude that less is expected of them.

The `k12-lesson-differentiation` skill, published in Anthropic's `anthropics/k12-teacher-skills` GitHub repository, addresses this in its output contract, the hard requirements that Claude loads before making any document. The skill adapts an existing lesson into below, at and above proficiency-level versions. For below-tier documents, meaning the student pages for the below-level group, the contract sets a rule called "asset framing": student-facing language must not signal reduced expectations.

Scaffolds are the supports built into a task, such as an organizer or a sentence support. Under asset framing they appear as natural task design and are never announced as supports. Her students get the help, and nothing on the page flags it as help.